**Troubleshooting first-run problems with Claude Managed Agents in Java**

**The `com.anthropic` imports do not resolve.** Confirm that the Anthropic Java SDK is in the Maven build: groupId `com.anthropic`, artifactId `anthropic-java`, version `3.24.0` for the code on this page.

**The environment classes cannot be found.** Check the package name in the imports. `EnvironmentCreateParams`, `BetaCloudConfigParams` and `BetaLimitedNetworkParams` all belong to the beta package `com.anthropic.models.beta.environments`.

**The client has no credentials.** A client made with `AnthropicOkHttpClient.fromEnv()` takes its credentials from the environment. Make sure one of three things is present: `ANTHROPIC_API_KEY`, `ANTHROPIC_AUTH_TOKEN`, or a profile from `ant auth login`. Pasting a key into the code is the wrong fix, since environment-based resolution is the preferred setup for local development.

**It is unclear which saved ID belongs to the environment.** Look at the prefix. The value returned by `environment.id()` starts with `env_`.

**There is nothing to pass as the session's agent.** A session depends on an agent, the object that carries the model, system prompt and tools, and that agent must exist beforehand. In Java code the required first step is `client.beta().agents().create()`. With the agent in hand, the session request identifies it in one of two ways:

- by ID, with `.agent(agent.id())`
- with the typed builder, `BetaManagedAgentsAgentParams.builder()...build()`

The session itself is then created with `client.beta().sessions().create`.